# Decision Guide: What to Do with Each Block When Reading a Notion Page

Code that reads a page body with `GET /blocks/{id}/children` meets some blocks that need special handling. This guide follows the Notion API reference in the notion-api skill of Anthropic's claude-tag-plugins repository.

**Start with `type`.** All blocks carry `object: "block"`, `id`, `type`, `has_children`, `created_time` and `last_edited_time`, and the payload is found under the key whose name matches `type`. Recurse wherever `has_children` is `true`.

**Is it an `image`, `video`, `audio`, `file` or `pdf`?** Check the payload's own `type`. The shape `{type:"external", external:{url}, caption}` points to an outside URL. The shape `{type:"file", file:{url, expiry_time}}` is hosted by Notion, and its URL expires after about 1 hour, so re-fetch the block when the link has lapsed. Creating such a block accepts only `external`.

**Is it a `child_page` or `child_database`?** Treat it as a read-only marker that holds `{title}`. A new child page comes from `POST /pages` with a `page_id` parent, and a new child database comes from `POST /databases`.

**Is it a `synced_block`?** Read `synced_from` in the payload `{synced_from: null | {block_id}, children?}`. A `null` value identifies the original, and `{block_id}` identifies a reference.

**Is it a `link_preview`?** Its `{url}` can be read, but the block is read-only and the API cannot create one.

**Is it `unsupported`?** The API can't represent the underlying block type, which happens with some templates, buttons and AI blocks. The payload is `{}`, and the block is a read-only placeholder.